Rahul is drafting a request for Claude to generate a client's investment workbook, and his outline has grown to nine tabs. He wonders how large the request should be and how long he will wait for the file.

A smaller workbook is the model to follow when using Anthropic's Excel skill (`skill_id` `"xlsx"`). The Claude Cookbook notebook "Claude Skills for financial applications", written in Python and set to `claude-sonnet-5-5`, keeps its portfolio analysis workbook to a focused 2 sheets, which it describes as optimized for the Skills API. "Portfolio Overview" holds the holdings and summary figures, and "Sector Analysis & Risk" holds sector allocation, risk metrics and rebalancing recommendations. The expected generation time is 1-2 minutes.

The notebook's testing found that 2-3 sheets per workbook works reliably. For complex dashboards such as Rahul's, it recommends several focused files in place of one complex file.